**Which version string do I use to turn on the bash tool? Python SDK.**

Use `bash_20250124`, the current version of the Claude API bash tool, which lets Claude request shell commands for your application to run. Pass it in the `tools` list of `client.messages.create`, along with the name `bash`:

```python
client = anthropic.Anthropic()

response = client.messages.create(
    model="claude-opus-5-6",
    max_tokens=1024,
    tools=[{"type": "bash_20250124", "name": "bash"}],
    messages=[
        {"role": "user", "content": "List all Python files in the current directory."}
    ],
)

print(response)
```

That one dictionary is the entire tool definition. The example uses Claude Opus 5.6, one of the supported models, and this version of the tool needs no beta header.